**Which Claude models wrote the longest search queries in Anthropic's research benchmark, and was there a limit?**

**Answer:** There was a limit in the evaluation harness's own search tool. In the November 3, 2026 DeepResearch Bench II runs, a query over 120 characters was cut at the last whole word, and the agent was told about the cut. How often it happened varied by model:

- Claude Fable 5.2 (pre-release): 57% to 59% of searches
- Claude Sonnet 5.5 at `high` effort: 49%
- Claude Opus 5.5 at `medium` and Claude Fable 5.1 at `low`, `medium`, and `high`: 26% to 31%

Fable 5.2 crossed the limit most often. Comparing its runs within a single task, however, those with more cut searches did not score lower.